Each hotel using a guest-messaging agent has its own Claude credential, and the back-end developer needs the exact request that renews it before the hour is up.

Linked billing in Claude Platform OAuth (a Beta Service) handles this with a `refresh_token` grant to `auth.claude.com`. No SDK covers that host, so the call is plain HTTP. Besides the refresh token, it carries the app's client authentication: `client_id` and a client assertion, meaning a JWT from your identity provider for the app's **Expected audience**. In Python, without failure handling:

```python
import os
from pathlib import Path

import httpx2  # comes with the Anthropic SDK


def refresh_tokens(refresh_token: str) -> dict:
    assertion = Path(os.environ["CLIENT_ASSERTION_FILE"]).read_text().strip()
    response = httpx2.post(
        "https://auth.claude.com/v1/oauth/token",
        json={
            "grant_type": "refresh_token",
            "refresh_token": refresh_token,
            "client_id": "clid_01ABcDeFgHiJkLmNoPqRsTuV",
            "client_assertion_type": "urn:ietf:params:oauth:client-assertion-type:jwt-bearer",
            "client_assertion": assertion,
        },
        timeout=10,
    )
    if not response.is_success:
        raise RuntimeError(f"Refresh failed: {response.status_code}")
    return response.json()
```

Substitute your app's own `client_id`, and keep automatic retries off for this request.